# Decision guide: how a policy clause gets compiled in the Claude Cookbook moderation pipeline

In the Claude Cookbook guide to content policy enforcement, Claude acts as a compiler that turns each clause of a prose policy into JSON rules over typed fields. Three options are tried for every clause, always in the same order. The clauses quoted here come from the guide's fictional ad policy.

| Order | Question | Result |
|---|---|---|
| 1 | Can an operator on an existing field express it? | A rule over that field |
| 2 | Does it need a judgment about the content? | A derived judged field, plus a rule that references it |
| 3 | Does it need external data? | An entry in `uncompilable` |

**Existing field.** When the extraction schema already has the fact, a plain comparison is enough and nothing new is created.

**Derived judged field.** "Alcohol creatives must not depict anyone who appears to be under 25" matches no field. The compiler manufactures one, called an LLM assertion, whose `judge` instruction is a precise yes/no question:

```json
"derived_fields": {
  "depicted_person_apparent_under_25": {
    "type": ["boolean", "null"],
    "judge": "True if any person depicted appears to be under 25. Null if no people or indeterminate.",
    "source_policy": "1.1"
  }
}
```

Rules reference this entry like any other field. Its answer is produced in the same single extraction call that fills every other field, so the rule engine never calls a model. A null judgment still routes to review.

**Uncompilable.** Checking that an advertiser holds a gaming license would require a registry lookup, which no field or judgment can supply. Such a clause is surfaced rather than dropped.

The three outcomes line up with the three top-level keys of the compiled ruleset document: `rules`, `derived_fields` and `uncompilable`.